**Someone in our planning meeting mentioned "Fable" and I assumed it was a codename for an Opus release. Was I wrong?**

Yes. Fable is its own line of Claude models, and Claude Fable 5.2 (`claude-fable-5-2`) is the latest model in it. The latest Opus is a separate model, Claude Opus 5.6.

Fable 5.2 is Anthropic's most capable model open to all customers, built for demanding reasoning and long-horizon agentic work. Anthropic documents its breaking changes, feature support and pricing, which are the items to bring back to your planning meeting.

Two checks apply before adoption. Look up the breaking changes in the migration guide before moving existing code to Fable 5.2. If your organization has a zero data retention (ZDR) arrangement, review the data retention requirements for Fable 5.2 first.